**Worked example: what the prompt asked for and what Claude Haiku 5.5 returned**

In the Claude Cookbook recipe "Using Haiku as a sub-agent" (March 13, 2024), Claude Opus 5.5 wrote a prompt for sub-agents, which are Claude Haiku 5.5 calls that each read one Apple earnings PDF as images. This example compares that prompt with the sample answer for Q4 FY23.

**The format rules.** The prompt required headings that mirrored its sections and tables laid out as Metric | Current Quarter | Prior-Year Quarter | $ Change | % Change. Figures were to be kept exactly as reported, with their units and period labels. It wanted page or section references wherever possible, plus a closing summary of 3–5 sentences on the main net sales drivers, drawn only from the document.

**The optional requests.** Under "Supplementary context (if available)", the prompt named gross margins with percentages, guidance or other forward-looking commentary, notable launches of products or services, and sequential comparisons, limited to those the document itself made.

**The answer.** Claude Haiku 5.5 replied in structured Markdown and filled in the period names as column headers:

| Metric | Q4 FY23 (Sept 30, 2023) | Q4 FY22 (Sept 24, 2022) | $ Change | % Change |
|---|---|---|---|---|
| Total Net Sales | $89,498 million | $90,146 million | $(648) million | (0.7%) |

Further tables covered net sales by category and products versus services. Services, for instance, appeared at $22,314 million against $19,188 million a year earlier, a 16.3% rise, while Total Products fell from $70,958 million to $67,184 million. For the filing or release date, Claude Haiku 5.5 gave no value and said that the pages provided did not explicitly state one.